**Worked Example: Reading a Claude for Manufacturing Figures Block**

Anthropic's Claude for Manufacturing plugin requires, in `shared/computed-figures.md`, that each count, total, ratio, percentage and "N of M" shown to a user be computed by code over the current session's data and printed from that result, with no retyping, rounding from memory or paraphrase. Each run that reports a number emits the results as a code-produced figures block, one row per figure, ahead of the prose that uses them. Three rows from the file's example:

| Figure | Value | Computed from | Filter or query |
|---|---|---|---|
| Maintenance records, HAAS-VF4-02 | 9 | maintenance export | `asset_id == "HAAS-VF4-02"` |
| Measured ÷ upper control limit | 1.87 | inspection export | measured and limit both from the same computation |
| PM plan documents found | 0 — **not found by search** | M365 library | search "PM plan"; folder not enumerated |

The first row gives a count along with the export and the filter that produced it.

In the second row, the ratio 1.87 and its parts come from one computation. Calculating the control limit in code and finishing the division mentally is what the file forbids.

The third row is a negative claim, so it cites the search that returned nothing. Because the folder was not enumerated and a search tool may be incomplete (SharePoint search under-reports, according to the file), the value reads "not found by search" and makes no claim that a plan does not exist.

The block is mandatory for a stated reason: a rule that only says "check your numbers" can be skipped without anyone seeing it. As an output, it lets a reader check the figures without re-running anything.